Citations on a PDF `document` block in the Claude API depend on extractable text. The API pulls the text out of the PDF and divides it into sentences, and citations, the passages returned in support of each claim, are drawn from that text. Images cannot be cited by Claude on any model that supports the feature, `claude-opus-5-6` included. A PDF that is only a scan of a document, with no text to extract, is therefore not citable. The PDF type fits files that have text content.